**A login form that gets rejected**

"Invalid credentials," says the irrigation vendor whenever a golf-course groundskeeping agent posts its form-encoded token request. The key is correct, and the superintendent's developer entered it through the Claude Console that morning.

In Claude Managed Agents (beta), an `environment_variable` vault credential is a placeholder inside the sandbox, replaced with the real secret at egress only in enabled locations. Console-created credentials enable header injection only. This client puts the secret in the request body, so the placeholder goes through literally and the vendor answers with its own authentication error.

Update the credential to allow body substitution:

```json
{"injection_location": {"body": true}}
```

The update merges, leaving `header` enabled. For future keys, enable body injection in the Console form at creation. One caution applies to token requests: substitution is outbound only, so any token the vendor returns arrives in the sandbox unredacted.